A Claude API response that begins with a tool call and holds no `thinking` block, even though thinking was on, is the expected result when the request forced tool use: a forced tool call bypasses thinking. The thinking mode that permits this is adaptive thinking, set with `thinking: {"type": "adaptive"}`, where Claude decides when and how much to think. Support is not universal, because some models reject forced tool use under adaptive thinking, so the skipped thinking applies only where the forced call is accepted.